**I've always thought of Research as a tool for the public web. Can Claude include my email, calendar and docs, or do I have to paste those in?**

Research covers both. Once it is turned on, asking Claude a question kicks off the research process across the web and your internal context, such as Gmail, Google Calendar, and Google Docs. The condition is that those services are connected to Claude through the Google Workspace connectors. When planning a team offsite, for instance, Claude can draw on your connected Google Calendar and Gmail alongside web results. Research needs web search turned on and a paid plan (Pro, Max, Team, or Enterprise), and it runs on the web, Claude Desktop, and Claude Mobile.